`target.service_account.service_account_name` is a read-only String on the `anthropic_federation_rule` resource of the Anthropic Terraform provider. It reports the display name that the rule's target service account has at read time, and it is ignored on writes. The neighboring attribute `service_account_id` is the one that holds the tagged ID of the service account to mint tokens for.